The GitHub plugin is an entry in the Claude plugin marketplace that connects Claude Code directly to GitHub's platform. It makes this connection through the official GitHub MCP server, which the marketplace listing describes as a server for repository management. With the plugin in place, a developer can interact with GitHub's full API from within Claude Code.